**Log triage checklist: "we can't see Claude's reasoning"**

Use this checklist when a logged Claude API response shows no reasoning. Start by listing the `type` of every block in `content`, because a blank block and an absent block have different causes.

**Step 1. Is there a `thinking` block with a signature but no text?**
Then the block exists and its text was not returned. Many models default `display` to `"omitted"`. Add `display: "summarized"` to the `thinking` parameter and try again.

**Step 2. Is there no `thinking` block at all?** Work down this list, which runs from most to least likely.

- [ ] *Was the request easy?* Under adaptive thinking, where Claude decides whether to reason, it answers directly when it can and produces no block. If the request deserved more reasoning, increase effort. Be aware that there is no effort level at which a block is certain.
- [ ] *Did the request include `thinking`?* Some Claude models do not think until that parameter is set.
- [ ] *What was `tool_choice`?* A value of `any`, or the name of a specific tool, forces a call, and the response then opens with that call. Switch to `auto` and let the prompt explain when the tool should be used.
- [ ] *Did the thinking setting differ from the previous request in the same tool loop?* A tool loop is the run of requests in which Claude calls tools and receives results within one turn. If the setting changes there, the API can leave thinking out of that request and return no error, so the log will hold no warning. Move the change to a point between turns.